**"Failed to fetch", "Load failed", and "timed out" connector errors in Claude for M365**

These three connector errors in the Claude for M365 add-in, deployed through a third-party platform, share one meaning: the browser gave the add-in no response from the MCP server. Four causes need checking. The host may be blocked, so confirm that the server's host and its authorization server's host are both on your network allowlist. The server may be missing CORS (cross-origin resource sharing) headers. The address may use `http`. Or the server may be slow to answer.